Scientific Rationale for Study Design (4.2) explains why a trial's design and control were chosen, in protocols drafted with Anthropic's clinical-trial-protocol skill (anthropics/healthcare). A randomized controlled trial is justified as the gold standard for efficacy, as a regulatory requirement or on ethical grounds. A single-arm trial is justified by rare disease, no standard comparator, ethical considerations or regulatory precedent, with similar trials cited. Placebo is justified when no effective treatment exists or in a placebo-plus-standard-care design. An active comparator is justified as current standard of care or regulatory preference.